**`response.content` is appended before `stop_reason` is read**

`response.content` holds all blocks of a Claude API reply, and a tool loop with thinking stores it first and checks `stop_reason` second. With that order, the closing answer and its thinking blocks reach the history too, ready for the next user turn. In the Python SDK:

```python
while True:
    response = send()  # wraps client.messages.create
    messages.append({"role": "assistant", "content": response.content})
    if response.stop_reason != "tool_use":
        break
    ...  # return tool results
```

A value of `"tool_use"` keeps the loop going, and every other value ends it.